**Self-hosted sandboxes are the exception**

The self-hosted sandbox option in Claude Managed Agents (beta) is recommended under a single condition: the agent's tools must run on infrastructure you control. Choosing it makes you responsible for securing the sandbox, including its isolation and hardening, and environment variable credentials are not available with it. When that condition doesn't apply, Anthropic recommends the cloud sandbox, which Anthropic secures.